**If I give my agent a dozen Agent Skills, does all of that text sit in the prompt from the first turn?**

No. An Agent Skill is a directory of instructions and optional resources, and at startup Claude's system prompt carries only a short snippet for each equipped Skill: its name and description. Those snippets are appended to the agent's core system prompt. For a custom Skill named `pdf-processing`, the startup entry reads:

```
pdf-processing - Extract text and tables from PDF files, fill forms, merge documents. Use when working with PDF files or when the user mentions PDFs, forms, or document extraction.
```

A dozen Skills therefore contribute a dozen entries of this kind, at roughly 100 tokens each. The instructions in each Skill's `SKILL.md` stay on the filesystem until that Skill is triggered.